**Decision guide: inner loop or outer loop?**

The 4D Framework for AI Fluency, from Claude Academy's AI Fluency for Builders course, sorts its competencies into an inner loop and an outer loop. Use the questions below to find which one fits the situation in front of you.

**Are you deciding whether AI should touch this part of the work?** That is Delegation, which means deciding what AI handles and what stays with you. In a builder's work, it covers the decisions about what AI should and shouldn't handle in a build. Delegation sits in the outer loop.

**Are you asking who answers for the result once it ships?** That is Diligence. Under the framework, you own the final result fully, regardless of the role AI played in producing it. Questions about responsibility, testing, and accountability for what you ship all fall here. Diligence is the other half of the outer loop.

**Are you in an everyday exchange, asking AI for something and looking at its reply?** You are in the inner loop, which is made up of Description and Discernment and guides daily AI interactions.

| Situation | Loop | Competencies |
|---|---|---|
| Bigger decisions about when and how to use AI | Outer | Delegation, Diligence |
| Day-to-day interactions with AI | Inner | Description, Discernment |

Consider a developer adding a feature. Choosing to let AI draft one module while writing another by hand is Delegation. Testing the feature and standing behind it at release is Diligence, even for the module AI drafted. The back-and-forth that produced that draft ran through the inner loop.